**Q: Am I right that `stream_turn` in the commerce-agents shopping agent modifies my `messages` list in place, so I can just save it afterward?**

Yes. For `ShoppingAgent.stream_turn` in anthropics/commerce-agents, `messages` is the conversation so far, ending with the user's message. The turn appends its context to that list as a system message, covering the profile, cart, memory facts, page and clock. It then appends its assistant messages and tool results. All of this happens in place and without editing anything earlier, so the host stores the list as is.

One exception applies to a model before 5.5, which gets a different loop. That loop sends the context as a second system block and compacts a long `messages` list; when the `turn_complete` event has a nonzero `results_cleared`, the host stores the whole list again.